**How to take a ThunderPhone agent from description to deployment in Claude**

The ThunderPhone connector for Claude manages AI phone agents in a user's ThunderPhone workspace. These steps follow one agent from idea to launch and name the connector tools that match each stage.

1. **Describe the agent.** Tell Claude in plain language what the phone agent should do, and pick its voice and languages. The connector's creation tool is `create_agent`, and `get_agent` retrieves an agent.
2. **Supply reference material.** An agent can have a knowledge base attached. The relevant tools are `create_knowledge_base` and `add_knowledge_document`.
3. **Prepare tests.** The connector can generate test scenarios with `generate_test_scenarios`, and it also offers `create_test_scenario`.
4. **Simulate calls.** Run simulated calls against the draft, which is the version of the agent that has not gone live, and read the results for each scenario.
5. **Deploy.** Once the per-scenario results have been read, `deploy_agent` deploys the agent.

Three more tools handle housekeeping. `duplicate_agent` copies an agent, `discard_agent_draft` discards a draft, and `delete_agent` deletes an agent.

Expect an extra step with the last two. ThunderPhone's listing says that deleting an agent and discarding a draft each need a second confirmation before anything changes. That requirement also covers deleting a phone number and starting a calling campaign. Pausing or stopping a campaign is handled differently and never waits for confirmation.